When many agent sessions need the same sandbox setup but must run apart from one another, Claude Managed Agents handles both needs with one resource. The setup is defined a single time and reused by ID at each session start, while each session runs in a fresh, isolated Linux container of its own. That reusable sandbox configuration is called an environment. Managed Agents is in beta and uses the beta header `managed-agents-2026-04-01`.